**Q: The skill is called `ebook-lead-magnet-builder`, so it only makes ebooks, right?**

The name is narrower than the skill. A lead magnet is an item offered in return for an email signup, and an ebook is just one format this skill handles. According to the Claude marketplace listing for the Email List Growth - Automations.app plugin, `ebook-lead-magnet-builder` chooses and drafts a lead magnet such as an ebook, checklist, template, calculator, swipe file or mini email course. It also plans the signup and the delivery of whichever format is picked.